**Single-use `requestState` in MCP**

`requestState`, the string a client echoes back when retrying under the MCP 2026-07-28 Multi Round-Trip Requests pattern, does not become single-use just because it is bound to a principal, a short TTL and an originating request. Those bindings limit the replay window and prevent reuse across users and requests. A server for which a given `requestState` must be consumed at most once, as with one-time redemptions, MUST enforce that invariant on the server side.